**A third route besides the console and gcloud**

Creating a Google Cloud KMS key for Claude and granting Anthropic access can be done by hand in the Google Cloud console or with the gcloud CLI. The customer-managed encryption key (CMEK) setup can also be delegated. Typing the line below hands the job to Claude Code:

```text
/claude-api help me configure a customer-managed encryption key with Google Cloud KMS
```